**Our workers are throwaway containers started every hour by a scheduler, with no database behind them. Can they still read Anthropic's Compliance API Activity Feed?**

Yes, that setup is the case for window polling. Each run queries a time range, using `created_at.gte` as the lower bound and `created_at.lt` as the upper bound. The pattern suits pipelines on a fixed schedule with stateless workers.

One condition applies: your pipeline must tolerate replayed or overlapping windows, so deduplicate on the activity `id`. Keep `created_at.lt` at least 1 minute in the past so that the window's activities are already queryable. If you later want lower latency and can store a cursor durably between runs, cursor-driven incremental reads return the same `Activity` objects.